**Two entries in the secrets vault, both labeled "admin"**

A hotel group's automation developer maintains scripts for two Claude organizations: one where engineers build a concierge bot on the Claude API, and one where staff use claude.ai. Her vault notes treat the two admin credentials as the same sort of thing, and a teammate asks whether they really are.

They differ in reach:

- A **Console Admin API key** manages a whole Claude Console organization, the kind used for building with the Claude API. Only admins can create one.
- An **Enterprise Admin API key** manages a Claude Enterprise organization, the kind used for Claude apps such as claude.ai, through the APIs its scopes cover.

She relabels the entries by organization type. Beside the Console key she notes that it is organization-wide and admin-created. Beside the Enterprise key she lists its scopes, because they decide which APIs her scripts can use.